# Review: a team's cleanup checklist for Claude Desktop worktree sessions

A teammate proposed this checklist for tidying the Code tab of Claude Desktop, where the team runs each session in its own Git worktree, an isolated copy of the project.

```
1. Ask Claude: "archive the sessions whose PRs have merged"
2. Claude always asks before archiving, so nothing slips through
3. If Desktop warns about uncommitted changes, click "Archive anyway"
4. .env is safe, because it lives in the worktree
5. Deal with untracked files after the PR merges
```

**Step 1: approved.** Claude can list your other Code tab sessions, read what they've been doing, message them, and rename or archive them from a plain-language request like this one.

**Step 2: incorrect.** The approval card appears before Claude archives a session, except in Auto mode and Bypass permissions mode, where Claude can archive without one. Tell people to switch to Manual if they want to be asked.

**Step 3: needs a warning.** **Archive anyway** discards the uncommitted changes. Anyone who wants them should cancel and commit.

**Step 4: incorrect.** Files that Git ignores, `.env` among them, don't count as changes, so Desktop can delete the worktree that holds them. Copy them to a folder outside the worktree before the session is archived, and move that instruction to the top of the list.

**Step 5: wrong order.** When untracked files are the only changes, Desktop can delete them without asking after a pull request that Claude opened in the session merges. Commit the files worth keeping before the merge.